`request_host` and `status` are the fields to read in a `request completed` line of the `mcp-proxy` log for a Claude Enterprise MCP tunnel. `request_host` carries the connector's hostname, which identifies the line for your call. `status` carries your MCP server's response. A `200` or `202` at the time of the request means the tunnel works, and `401` before sign-in is normal. With no line or another status for the call, find where the request failed.